Three features are on the roadmap at an education company: a trivia widget that answers one question at a time, a playground where customers choose their own model from a dropdown, and a proof checker where each step is hard. Someone suggests giving all three a cheap model that asks a smarter model for help.

That pattern is Claude Platform's advisor tool (beta, header `advisor-tool-2026-03-01`, tool type `advisor_20260301`), where an executor model consults a higher-intelligence advisor model. All three features are weaker fits. Single-turn Q&A leaves nothing to plan. A pure pass-through model picker already lets users set their own cost and quality tradeoff. A workload in which every turn genuinely requires the advisor's full capability is also a weaker match.

The tool fits long-horizon agentic work, such as coding agents or multistep research pipelines, where most turns are mechanical and the plan matters.